**Questions and answers: the agent's view from inside an openshell-policy sandbox**

These answers concern the openshell-policy quickstart in Anthropic's claude-quickstarts repository, which runs Claude Managed Agents sessions in NVIDIA OpenShell sandboxes under a signed limit on network access called a ceiling.

*How does an agent learn to ask for more access?*
The sandbox image is the one from the `../openshell` demo with one addition, OpenShell's policy advisor guide. It ships as `openshell-skills/` under Apache-2.0 and explains to the agent how to propose a rule.

*Can the agent see its session token?*
It can. Its shell can also call the six routes in the base policy, the policy that every sandbox receives.

*Does the policy confine those routes to the agent's session?*
Four of the six are pinned to its own session. The two work item routes are pinned to the environment and no further, which leaves the API's check of the token as the barrier between sessions on those routes.

*Is `always_ask` a safeguard that the agent cannot influence?*
The README says not to count on that for a tool that runs in the sandbox. One of the four session-pinned routes posts events to the agent's own session, and the public docs do not state which event types a session token may post.

*Can the agent reach the gateway's client certificate?*
Whoever holds that certificate can manage every sandbox and approve any rule. The dispatcher, the reviewer and the collector all use it. When gateway TLS is on, the Docker driver gives the same certificate to each sandbox's supervisor container, which the agent's container cannot read.